Marta's team runs a language-school app, and she is adding chat and live transcription to its Linux component. She already includes one file for audio controls and wonders whether she can work out the other file names from it.

Mostly she can. The Zoom Video SDK for Linux keeps its helper headers, which declare feature-specific interfaces, in a `helpers/` folder. Most follow the pattern `zoom_video_sdk_<feature>_helper_interface.h`. The Zoom plugin in Anthropic's knowledge-work-plugins repository lists these feature parts: `user`, `audio`, `video`, `share`, `chat`, `recording`, `livestream`, `livetranscription`, `phone` and `video_source`.

Marta's includes become:

```cpp
#include "helpers/zoom_video_sdk_audio_helper_interface.h"
#include "helpers/zoom_video_sdk_chat_helper_interface.h"
#include "helpers/zoom_video_sdk_livetranscription_helper_interface.h"
```

`livetranscription` and `livestream` are each written as one word, while `video_source` has an underscore. The pattern is not universal: the command channel and raw audio sending headers are named differently.